`analyzing-test-coverage`, part of the Quality Supervisor plugin in the Claude marketplace, finds where a Qase project's test coverage is thin. The listing says to use it when the user asks about test coverage or coverage gaps. It also applies to questions about what isn't tested, which areas are untested or what is missing tests.